Remove a saved SSH host key only after matching fingerprints. Read the fingerprint of the named key type on the server, never over the questioned connection (for ECDSA on Linux or macOS, `ssh-keygen -lf /etc/ssh/ssh_host_ecdsa_key.pub`). A mismatch with the warning means stopping and contacting the security team. After a match, run `ssh-keygen -R git.example.com` locally with the displayed host name, or `ssh-keygen -R "[git.example.com]:2222"` for ports other than 22. Repeat the check below, accepting only an identical fingerprint.

```bash
ssh -o "KexAlgorithms=-diffie-hellman-*,mlkem*,sntrup*" -o "HostKeyAlgorithms=-ssh-dss*,ssh-rsa*" -p 22 git.example.com
```

These steps, for the Claude Desktop older-servers change in Claude for Government and third-party (3P) deployments, handle `REMOTE HOST IDENTIFICATION HAS CHANGED` after a recent key addition.